A device can be enrolled in MDM and still let shell commands in Code sessions reach hosts with no limit from Claude Desktop on third-party (3P). The app needs a managed source of its own, and a local configuration file isn't one, even if a script copied it there. When that file is the only configuration and the egress allowlist `allowedEgressHosts` is missing from it, Claude Code's sandbox doesn't switch on by itself. The exception is a configuration where `blockReadsOutsideWorkingDirectories` is `true`.